A condo association's software vendor turns meeting recordings' transcripts into minutes with the Claude API. After trying several mixes of model and `effort`, two engineers disagree. One wants the lowest price per token, and the other wants the highest score.

The cutover decision reads from a plot instead. Each configuration becomes a point, with eval score on one axis and cost per task on the other. Cost per task is the right unit because a cheaper model that fails still bills its tokens, and then the retry.

The engineers then take the Pareto frontier, the set of configurations that no other candidate beats on both score and cost. Anything off the frontier is out, and the winner comes from what remains. For a production cutover, the bar is around fifty cases and at least five trials per configuration, followed by a shadow run on live traffic.